# Sorting Claude Tag Terraform changes by what they destroy

Anthropic's Terraform provider manages Claude Tag's Slack channels, Slack workspaces and Bundle targets through the Claude Tag API, a beta for Claude Enterprise organizations only. A Bundle target attaches a Bundle to a channel or workspace. The operations below fall into three groups.

**Permanent loss.** Destroying `anthropic_beta_claude_tag_slack_channel` takes the channel out of Claude Tag, and its sessions and memory go with it. No undo exists. Editing the resource's `slack` argument leads to the same loss, because Terraform replaces the resource and removes the old channel. Sessions and memory don't move to the new channel, and neither does configuration that Terraform doesn't show, such as the list of plugins. Inspect the old channel in claude.ai before applying, and export the transcripts you must keep. Transcripts identify the channel by its agent ID.

**Configuration changes.** Destroying `anthropic_beta_claude_tag_bundle_target` detaches the Bundle. In a replacement, a new channel that is already set up gets first-apply treatment: settings that the block leaves out are cleared, and the stored values can't be recovered. Applying `settings = {}` to a workspace clears its settings, which can turn Claude on or off across the workspace. That apply fails when the workspace is on a restricted runner pool.

**Management ends, Claude Tag is untouched.** Destroying `anthropic_beta_claude_tag_slack_workspace` only stops Terraform from managing the workspace, whose settings remain. Clearing them therefore has to happen before the destroy. For a channel or a Bundle target, the equivalent exit is a `removed` block, or `terraform state rm` run before the resource block is deleted. A channel's `deletion_protection` argument blocks neither route.